**Q: Heard Dispatch got retired. Does that take Remote Control for Claude Code down with it?**

No. Remote Control for Claude Code isn't affected by the change. What was retired is Dispatch, a limited beta feature in Claude Cowork that let you message Claude from your phone and have it work on your computer. When Dispatch turns off, you lose the ability to message it or pair a new phone with it, and its notifications end. None of that applies to Remote Control for Claude Code.